Before adding a second weather server, Arjun wants to see the final URL with the region filled in, and he worries about a clash with the entry he already has. When the MCP Inspector web client (2.21.0 and later) imports from a Server Card, the JSON description of a remote MCP server, its configuration step answers both concerns.

**What will be saved** previews the URL and headers exactly as they will be saved and sent, with secret values masked. **Validation** reports the schema check, the URL that answered, and warnings such as a card fetched over plain HTTP; its header counts each kind. **Server name** defaults to an id derived from the card's name. When a server already holds that id, the default is the next free one, such as `weather-2`. If **Add Server** is disabled, the reason appears beside it.